# Decision Guide: Choosing a DELETE Call in the Zoom Phone API

Several Zoom Phone API operations remove something, and the end of the path decides what is removed. This guide covers line keys, monitoring groups and outbound calling exception rules, using the endpoint inventory in the Zoom plugin of Anthropic's knowledge-work-plugins repository.

**Is the target one member of a monitoring group?** Call `removeMember`, which picks out the member by extension ID: DELETE `/phone/monitoring_groups/{monitoringGroupId}/monitor_members/{memberExtensionId}`.

**Should all monitors or monitored members go?** Call `removeMembers`, which is DELETE `/phone/monitoring_groups/{monitoringGroupId}/monitor_members` with no member ID. Its name differs from the single-member operation by one letter. The same path lists members with GET (`listMembers`) and adds them with POST (`addMembers`).

**Is the whole group being removed?** Stop the path at the group ID: DELETE `/phone/monitoring_groups/{monitoringGroupId}` is `deleteMonitoringGroup`. If the group only needs a change, PATCH on that path (`updateMonitoringGroup`) is the call to use, and GET (`getMonitoringGroupById`) fetches the group.

**Is it a line key setting?** Line keys belong to an extension, so the path needs two IDs: DELETE `/phone/extension/{extensionId}/line_keys/{lineKeyId}` (`DeleteLineKey`). The shorter path `/phone/extension/{extensionId}/line_keys` reads position and settings information with GET (`listLineKeySetting`) and batch-updates it with PATCH (`BatchUpdateLineKeySetting`).

**Is it an outbound calling exception rule?** Choose the level first (account, site, user or common area), then send DELETE to `outbound_calling/exception_rules/{exceptionRuleId}` under that level's prefix. PATCH on this path updates the rule, while GET and POST on `outbound_calling/exception_rules` list rules and add one. No GET for a single rule is listed in the inventory.